**What the wildcard grant on Amazon Bedrock is for**

So that agents can pick up models released after your server's version, a self-hosted Claude Managed Agents server reads the model lists in Amazon Bedrock. That reading is the reason its AWS identity holds `bedrock:ListFoundationModels` and `bedrock:ListInferenceProfiles` on resource `*`. Model calls are covered separately, by `bedrock:InvokeModel` and `bedrock:InvokeModelWithResponseStream` on the models and inference profiles in use. The setting that turns off the list reading is `inference.list_models`:

```yaml
inference:
  provider: bedrock
  region: us-east-1
  list_models: false
```